**I see Unlink in two places in the Claude Console. Same button, right?**

They differ in reach. For Claude Platform OAuth Linked billing (beta), the Console offers these two:

- **Your app's Overview tab:** find the customer under **Linked customers** and choose **Unlink** in the row menu. Only the connection to that one app ends.
- **The User profiles page:** **Unlink** appears in a profile's row menu and at the top right of the profile's own page. It ends that profile's connections to every app you have, and test apps are included.

So if you run several apps and want to detach a customer from just one, use that app's Overview tab. The User profiles page cuts all of them at once.